"No verdict is a verdict" is a rule in ONCALL.md, the on-call policy template of Anthropic's On-Call Kit. It holds that absent evidence never moves an incident's state. "Mitigated?" with a question mark, "duplicate of INC-…" and an unparseable status line are the listed cases, and none of them changes what Claude reports. The rule also covers a person asking "any update?": that message is a question, not an update, so it must not reset the quiet clock that measures how long the incident's record or thread has been silent.